A head of people operations has rewritten the company's remote-work rules. The new document needs sign-off, staff need to confirm they have read it, and one team has asked to be excused from a clause. He checks whether the Sprinto plugin has anything for each step.

In the Claude marketplace, the Sprinto plugin's tool list includes four policy tools:

```
action__ADD_POLICY
action__ADD_POLICY_EXCEPTION
action__APPROVE_POLICY_V2
action__ASSIGN_POLICY_ACK_TO_EMPLOYEES
```

Their names line up with his tasks: adding a policy, adding an exception to one, approving a policy, and assigning a policy acknowledgment ("ACK") to employees. Sprinto's description says it helps authorized organization users search and manage policies. Anthropic does not control which tools the developer offers and advises using plugins only from developers the user trusts.